A second-year student named Hana has heard that one professor always recycles the same tricks, and she hopes an AI tool can simply tell her the questions on next month's Evidence final. The exam-forecast skill in the claude-for-legal law-student plugin shares her starting idea but not her hope.

The skill rests on the view that "Every professor's exam has fingerprints." The same hypo (hypothetical) structures recur, the same traps come back, and the same subject ratios repeat. That is why past exams are worth analyzing. The skill also sets a limit: "Not magic. A forecast, not a prediction." It cannot tell Hana what is on the exam. It can tell her what has been on the past exams she shares and what is likely to recur based on what the syllabus covers.